Network access to Claude on Microsoft Foundry can be narrowed, and the control is applied to the Foundry resource. A resource is the container that holds security and billing configuration, and deployments (the Claude model instances called through the API) are created within it. To put the restriction in place, add that resource to a private network, which on Azure means an Azure Virtual Network.